# Code review: a cleanup script for a memory store on Amazon Bedrock

**Goal of the change:** erase the description and remove the `pilot` metadata key from a Claude Managed Agents memory store (a named container for agent memories) on Amazon Bedrock. The store's metadata holds the keys `team` and `pilot`. The script calls the beta Update a Memory Store endpoint.

**Submitted request body:**

```json
{
  "description": "none",
  "metadata": {"team": "search"}
}
```

**Comment 1, on `metadata`.** This body assumes that the map overwrites what is stored. It does not: `metadata` lists changes, and any key left out keeps its value, so `pilot` would survive. A key is removed by setting it to `null`. A string value adds a key or replaces its value, which makes resending `team` unnecessary.

**Comment 2, on `description`.** The string `"none"` would become the new description, like any text of up to 1,024 characters. Passing an empty string clears the field.

**Comment 3, on headers and signing.** The `anthropic-version` header (a string) and the `anthropic-beta` header (an array of AnthropicBeta values) are optional on this endpoint. The revision below sends `2026-10-21` and `managed-agents-2026-04-01`, and has curl sign the call with AWS SigV4.

**Revised call:**

```bash
curl https://bedrock.$AWS_REGION.amazonaws.com/anthropic/v1/memory_stores/$MEMORY_STORE_ID \
    -H 'Content-Type: application/json' \
    -H 'anthropic-version: 2026-10-21' \
    -H 'anthropic-beta: managed-agents-2026-04-01' \
    --aws-sigv4 "aws:amz:$AWS_REGION:bedrock" \
    --user "$AWS_ACCESS_KEY_ID:$AWS_SECRET_ACCESS_KEY" \
    -H "x-amz-security-token: $AWS_SESSION_TOKEN" \
    -d '{"description": "", "metadata": {"pilot": null}}'
```

After this request the description is cleared, `pilot` is gone, and `team` still has its earlier value.